A warehouse inventory assistant's workspace writes two kinds of Claude data to the same Amazon S3 bucket, and the developer has drafted two separate API calls to disconnect them.

One call is enough. With customer-owned storage for Enterprise Frontier Safeguards (EFS, in beta on Claude Platform), an Admin API detach sets every storage field naming the bucket to type `internal`. There are two such fields, `inference_data_privacy.safeguards_storage` and `inference_data_privacy.transcripts_storage`, and a single workspace update can carry both. With the Python SDK:

```python
client = anthropic.Anthropic()

workspace = client.beta.organization.workspaces.update(
    "wrkspc_01JwQvzr7rXLA5AGx3HKfFUJ",
    inference_data_privacy={
        "safeguards_storage": {"type": "internal"},
        "transcripts_storage": {"type": "internal"},
        "human_review": {"type": "enabled"},
    },
    betas=["efs-2026-10-01"],
)
```

Switching `safeguards_storage` to `internal` takes the workspace off EFS. The `human_review` line turns Anthropic Human Review back on, because Anthropic might refuse a detach that leaves it off.